**Adding instructions or swapping tools after a conversation has started**

An agent sometimes needs new system-level instructions several turns in, or a different set of tools. With Claude Sonnet 5.6 on the Messages API, a developer can meet the first need by adding a system message partway through, and the second with a beta capability for changing tools. Teams coming from Claude Haiku 4.5, Claude Sonnet 4, Claude Sonnet 4.5, Claude Sonnet 4.6 or Claude Sonnet 5 gain these abilities by upgrading. Together they are known as mid-conversation changes.